Next quarter's software budget is due on Friday, and Amara, the finance manager at a market research agency, has a gap in it. The developers want to move to a newer AI model, and she needs to know whether the per-token rate will go up.

It stays where it was. Anthropic's changelog prices Claude Fable 5.1 at $10 / $50 per million tokens, the same as Claude Fable 5, the model it succeeds. Claude Mythos 5.1, which is for Project Glasswing participants, carries the same $10 / $50 price. Tokens are the units of text in which usage is billed.

Amara can carry the agency's Fable 5 rates over to her Fable 5.1 line unchanged. One item does differ: on Fable 5.1 and Mythos 5.1, cache reads drop to $0.25 per million tokens.